**`MaxIterations` sits beside the request, not inside it**

`MaxIterations` is a top-level field of `anthropic.BetaToolRunnerParams`, the parameter struct for the beta tool runner in the Anthropic Go SDK. It is a setting of the runner. The request itself, meaning the model, the token maximum and the messages, goes one level down in `BetaMessageNewParams`.

```go
anthropic.BetaToolRunnerParams{
    BetaMessageNewParams: anthropic.BetaMessageNewParams{
        Model:     "claude-opus-5-6",
        MaxTokens: 16000,
        Messages: []anthropic.BetaMessageParam{
            anthropic.NewBetaUserMessage(anthropic.NewBetaTextBlock("What's the weather in Paris?")),
        },
    },
    MaxIterations: 5,
}
```